A company sells a fleet-scheduling tool that some customers run on AWS, some on Google Cloud, and some through Microsoft. The tool depends on Claude reasoning through route conflicts before it answers, and the developer needs to know whether that capability is dependable in every deployment.

The capability is thinking, and it is a stable feature on each of these platforms:

- Claude API
- Amazon Bedrock
- Amazon Bedrock (bedrock-runtime)
- Claude Platform on AWS
- Claude Models on Google Cloud (Anthropic managed)
- Claude Models on Google Cloud (Google managed)
- Microsoft Foundry

All three customer groups are covered, and on none of the seven is thinking at a pre-stable status. Thinking is also eligible for zero data retention (ZDR), with the condition that restrictions apply to Covered Models.